Someone on a mobile team left a line blank after the colon in their Claude Code plugin's configuration, and the plugin's author now has an empty variable where a value should be. She wants a short way to fill such gaps.

The complete parsing example in the plugin-settings skill, from Anthropic's plugin-dev toolkit, uses bash default expansion, the `${NAME:-default}` form that supplies a fallback when a variable is empty. Each field read from the YAML frontmatter of the `.claude/my-plugin.local.md` settings file gets its fallback on the line right after it is extracted. For the numeric field, the pair looks like this:

```bash
MAX_SIZE=$(echo "$FRONTMATTER" | grep '^max_size:' | sed 's/max_size: *//')
MAX_SIZE=${MAX_SIZE:-1000000}
```

The other two fields are handled the same way, with `ENABLED=${ENABLED:-true}` and `MODE=${MODE:-standard}`. A line such as `mode:` with nothing after it therefore leaves the script in `standard` mode.